**Facilitator or Maintainer: who runs an MCP Interest Group?**

*I thought every group needed an official MCP maintainer attached, and that "facilitator" was just another word for it.*

They are two different roles, and the official one is optional. In SEP-1302, the Model Context Protocol governance proposal created on 2025-08-05 (Final, kept as a historical record), a Facilitator is an informal role responsible for shepherding or speaking for a group. A Maintainer is an official representative from the MCP steering group, and not every group is required to have one. What the roles share is responsibility for organizing the Interest Group, a discussion group focused on problems MCP might solve, so that it meets its expectations.